A grain cooperative gets its access to Claude through Microsoft Foundry. The developer building its silo-inventory assistant would like the SDK to run tool calls automatically, and he needs to know whether that convenience is limited to Anthropic's direct API.

It isn't. The SDK tool runner, which executes tools when Claude calls them and manages the conversation, is supported on these platforms, in beta on every one:

- Claude API
- Microsoft Foundry
- Amazon Bedrock
- Amazon Bedrock (bedrock-runtime)
- Claude Platform on AWS
- Claude Models on Google Cloud (Anthropic managed)
- Claude Models on Google Cloud (Google managed)

The cooperative can stay on Microsoft Foundry, define its silo lookups with the SDK's tool helpers, and hand them to the runner, keeping in mind that the feature has beta status there.